**Planning a new server from an old checklist**

Diego leads a team that is starting a code-review integration. A checklist from an earlier project says to have the client tell the server which folders to work with, and to ask the client for model completions.

Those items rely on two Model Context Protocol (MCP) client features, roots and sampling. Both were deprecated as of protocol version `2026-07-28` and are scheduled for removal, so new implementations should use alternatives:

- In place of roots, pass directories or files through tool parameters, resource URIs or server configuration.
- In place of sampling, integrate directly with LLM provider APIs. The protocol does not define a replacement for requesting completions through the client.

Diego rewrites the plan accordingly. The repository folder becomes a tool parameter, and the server calls an LLM provider's API itself when it needs a written review.